Quotas for Claude in Amazon Bedrock start at a default of 2 million input tokens per minute (TPM). You can ask for more, and a request of up to 5 million input TPM and 500,000 output TPM needs no additional Anthropic approval. Requests-per-minute (RPM) limits are handled separately: AWS enforces them on the Bedrock side, so contact AWS Support to have them adjusted.